**I assumed one connector covers the whole Claude Enterprise MCP tunnel, using the tunnel's domain. Is that how it works?**

It's one custom connector per MCP server, each with its own URL. Build the URL from three parts: the route name (the name mapped to the server in the tunnel stack), the tunnel domain shown on the tunnel's page, and the server's path. For a route named `docs` and a server path of `/mcp`:

```
https://docs.abc123.tunnel.anthropic.com/mcp
```

Here `docs` is the route name and `abc123.tunnel.anthropic.com` is the tunnel domain. The path appears only in the connector URL, since a route's internal URL has none. An Owner or Primary Owner adds each connector in claude.ai.